**Q: One of our systems isn't integrated yet. With anthropics/commerce-agents, I figured I'd unregister its tool until it's ready. Is that the way?**

No. A system that is not wired yet is represented by a backend method that fails, and its tool stays registered so that the prompt bytes do not change. On the merchant side, such methods raise `ChangeNotApplicable`, defined in `merchant_agent/changes.py`. Do not confuse this with `NotOffered` from `shopping_agent/backend.py`, which is a narrower signal. `NotOffered` covers one item or one seller that the store does not serve while the system itself is on. Removing tools is reserved for a third case, a system the business does not have at all.